While adding a Claude API bookkeeping helper to an invoicing service for freelancers, a developer drafts a plan to invent a short code for each freelancer, such as initials plus a signup year, so that Anthropic can tell them apart.

Claude Platform supplies the identifier itself through user profiles. When the developer creates a user profile for an end customer, meaning a customer who uses Claude through the product, Anthropic gives the profile an opaque ID. That ID holds none of the details the developer provides. The service then sends the ID with every Claude API request it makes for that freelancer, whether the request categorizes an expense or drafts a payment reminder. With the IDs in place, a restriction or a ban can apply to one user profile instead of the whole organization.